**Q: Who is Aivar Innovations, and what does it say it builds?**

Aivar Innovations Private Limited is a Preferred-tier partner on the Claude marketplace's Service partners page, which lists certified experts who help organizations roll out Claude. The company describes itself as a "co-build AI studio" that takes enterprises beyond pilots to production. According to its listing, it builds governed agentic systems, enterprise AI and cloud-native platforms with built-in compliance. It names its target sectors as BFSI (banking, financial services and insurance), healthcare and other regulated industries.